**`modelcontextprotocol/ext-auth`**

The `modelcontextprotocol/ext-auth` repository holds official Model Context Protocol (MCP) extensions for supplementary authorization mechanisms beyond the core specification. Two of its extensions are at the Stable stage. OAuth Client Credentials provides the OAuth 2.0 client credentials flow for machine-to-machine authentication. Enterprise-Managed Authorization is a framework for enterprise environments that require centralized access control.